Two retention periods, 14 days and 90 days, appear in the Claude marketplace listing of one shared memory connector. The 14-day period covers the topic of any team search that found nothing, stored with secrets removed. The 90-day period covers which facts each person was shown. Alongside these, the service keeps what users and their agents save. The listing that makes these statements is the one for KoalaFix.